If Claude, working through a Claude Tag federated cloud connection, asks S3 or Cloud Storage to delete `reports//may.csv`, the object actually deleted can be `reports/may.csv`. Reads and overwrites can land on the wrong object in the same way, and a name such as `reports/./may.csv` collapses to that same path. The cause is Agent Proxy, which currently rewrites some paths on requests that the connection covers (this may change). Keep doubled slashes out of any object name Claude will handle.